**Q: What are the core types in the Zoom Contact Center iOS SDK?**

A: The partner-built Zoom plugin for Claude, kept in Anthropic's knowledge-work-plugins repository on GitHub, has a contact-center skill with an iOS reference map, a short index of the SDK's names. That map lists four core types for the Zoom Contact Center iOS SDK:

- `ZoomCCInterface`
- `ZoomCCContext`
- `ZoomCCItem`
- `ZoomCCCampaignInfo`

All four share the `ZoomCC` prefix. The map keeps these core types in their own group, apart from the SDK's service protocols, such as `ZoomCCChatService`, and its delegate protocols, such as `ZoomCCServiceDelegate`.